**Avoiding a Linux machine where every sandboxed command fails**

On a Linux device or SSH host running Claude Desktop Code sessions, a user can find that all sandboxed shell commands fail. This happens when both sandbox packages are installed but one of them, `bubblewrap`, can't start for that user. Administrators avoid it by holding back the second package, `socat`, until `bubblewrap` has been installed by itself and has passed every check that it starts. Holding it back has a cost: unless a setting requires the sandbox, shell commands run unsandboxed on a machine without `socat`.